# Worked example: "Marketplace couldn't be added" on claude.ai

Priya works at a company on a Claude Team plan (GitHub Enterprise Server support covers Team and Enterprise plans). The company keeps its plugin marketplace, a repository that catalogs plugins, on its self-hosted GitHub Enterprise Server (GHES) instance. She tries to add it from her claude.ai user settings and gets "Marketplace couldn't be added".

**First guess: the instance is not set up.** An Owner connected it already, and her teammates are connected. Neither point settles the matter, because this generic error is what appears when her *own* GitHub Enterprise account is not connected to Claude. That connection is the first thing to check.

**Second guess: use the button in the dialog.** On the Browse tab she finds "Connect to GitHub" and signs in. The option authenticates against github.com, which gives no access to GHES repositories. The dialog does not lead to the GitHub Enterprise connect flow.

**What works.** Priya opens claude.ai/code, brings up the repository picker and selects the connect option for the GHES instance. She then adds the marketplace again. Had she been an Owner, she could instead have used the GitHub section of **Organization settings > Git providers**: click **Connect** or **Add organization**, choose the GHES hostname under **GitHub instance**, and click **Connect**.

**A variant.** On other claude.ai surfaces, the same missing connection usually shows up as "Repository not found. If it's private, GitHub access is required", and the same connection steps apply.

**An alternative.** A colleague who prefers not to connect an account can ask an Owner to add the marketplace in the organization plugin settings.